The data retention requirement for Claude Fable 5.2 (`claude-fable-5-2`) is 30 days, and it is a model-specific requirement. As a result, Claude Fable 5.2 isn't available under legacy zero data retention, also written Legacy ZDR. One exception exists: Anthropic can expressly authorize it. Further detail appears in the Claude Platform documentation under Model-specific data retention requirements.